**Code review: a batch result loop that ignores failures (Anthropic C# SDK)**

The change under review reads the output of a job submitted to Claude's Message Batches API. Here `client` is an `AnthropicClient` and `batch` is a batch whose processing has ended.

```csharp
await foreach (var item in client.Messages.Batches.ResultsStreaming(batch.ID))
{
    if (item.Result.TryPickSucceeded(out var ok))
    {
        foreach (var text in ok.Message.Content.Select(b => b.Value).OfType<TextBlock>())
        {
            Console.WriteLine(text.Text);
        }
    }
}
```

**What is right.** The loop uses `ResultsStreaming`, which is the C# SDK's results method (a plain `Results` is not available), and it consumes the items with `await foreach`.

**Comment 1: the output has no label.** Each item has a `CustomID` next to its `Result`, and this code drops it. Results are not guaranteed to follow submission order, so a reader of this log cannot tell which request a line answers. Please print `$"{item.CustomID}: {text.Text}"`.

**Comment 2: errors vanish silently.** A request that failed produces no output at all. Add a branch after the success case that picks the errored outcome and reports its type:

```csharp
else if (item.Result.TryPickErrored(out var failed))
{
    Console.WriteLine($"{item.CustomID}: {failed.Error.Error.Type.Raw()}");
}
```

The doubled `Error.Error` is intentional, and the path ends with a call to `Raw()` on `Type`.

**Comment 3: two more outcomes exist.** Besides `TryPickSucceeded` and `TryPickErrored`, `item.Result` offers `TryPickCanceled` and `TryPickExpired`. Decide what the job should record for canceled and expired requests, so that every `CustomID` is accounted for.